One of five enclosure designs is the cheapest and lightest, but it exceeds the maximum height set in the requirements. A junior mechanical engineer plans to give it a poor score on size and let the totals decide.

The `trade-study-report` skill in Claude for Manufacturing handles this differently. It checks constraint compliance separately from scoring, and an option that violates a hard constraint is disqualified rather than given a lower score. The skill treats failing a hard requirement and scoring low as two different things and calls mixing them a common error.

If the height limit is a hard requirement, the tall enclosure never appears in the ranked comparison. It goes in its own list of disqualified options with the violated requirement named, and the other four are ranked by weighted total.